A math standard contains several separable ideas, called learning components, and a check aimed at just one of them yields signal a teacher can act on more readily. The one to pick is the most assessable: a real decision point in how students understand the math, which 1–3 items can probe and which distinguishes students at different levels of understanding. If components were returned by the standards lookup, all of them are reviewed first. This selection procedure is Step 3 of Anthropic's `k12-check-for-understanding` skill.